A `serverName` entry in Claude Code's `allowedMcpServers` list has no effect when the list also contains both `serverUrl` and `serverCommand` entries. Remote (HTTP or SSE) servers must then match a URL, and stdio servers must match a command, which leaves no transport for a name to match.

```json
{
  "allowedMcpServers": [
    { "serverUrl": "https://mcp.example.com/*" },
    { "serverCommand": ["python", "/usr/local/bin/approved-server.py"] },
    { "serverName": "github" }
  ]
}
```

Here the `github` entry never allows anything.